Before approving a draft, a senior analyst asks which few charts can never be missing from an initiation report. In Task 4 (Chart Generation) of the initiating-coverage skill, from Anthropic's financial-services repository, four charts are mandatory and must be present. They are chart_03, Revenue by Product, drawn as a stacked area chart; chart_04, Revenue by Geography, drawn as a stacked bar chart; chart_28, DCF Sensitivity, a heatmap for the discounted cash flow valuation; and chart_32, the Valuation Football Field, a set of horizontal bars showing each valuation method's range. These four are not extra charts on top of the required set. They count among the 25 required charts, where their entries carry a `[MANDATORY]` tag, as in this line:

```python
"chart_28_dcf_sensitivity_heatmap.png - DCF Sensitivity Heatmap [MANDATORY]",
```